At a small comics publisher, Claude is everywhere. The lettering tool calls the Claude API, a developer tunes prompts in the browser console, editors chat through company seats, and a freelance colorist pays for her own subscription. The developer wants one count of how often Anthropic staff viewed any of it.

Access Transparency supplies that count for the lettering tool alone. It writes `anthropic_access` events to the Compliance API Activity Feed for human access to content from covered surfaces, and the Claude API at `api.anthropic.com` is one.

The Playground in the Claude Console is not covered, so the prompt experiments fall outside the count. Claude for Enterprise (claude.ai seats) and Claude for Work are not covered either. The colorist's plan is excluded as well, since the consumer plans Claude Free, Pro, Max and Ultra are not eligible.